**Cleaning out a shared list of Claude beta headers. It has `ce-plugins-2026-09-01` and `telemetry-destinations-2026-08-11`. Which are still mandatory?**

Neither one. Both features left beta in mid-December 2026:

- `ce-plugins-2026-09-01` stopped being required for the Plugins API on December 14, 2026.
- `telemetry-destinations-2026-08-11` stopped being required for the telemetry destinations API, part of OpenTelemetry export, on December 16, 2026.

Dropping the plugins header takes more care. A Plugins API request without it must include a valid `anthropic-version` header. The response also changes: `content_scan.reason` values come back with underscores in place of hyphens, such as `credential_exposure` for `credential-exposure`. Check any code that compares those values.